**Telling a credential ID from a vault ID in a Claude API response**

Two identifiers appear in Anthropic's sample reply for a vault credential, and their prefixes differ. `vcrd_011CZkZEMt8gZan2iYPQfSkw` begins with `vcrd_` and is the credential's `id`. `vlt_011CZkZDLs7fYzm1hXNPeRjv` begins with `vlt_` and is the `vault_id`. The sample object labels itself with `"type": "vault_credential"`. It is the example response of Retrieve a Credential, a beta endpoint of the Claude API.